Mei prepares the development environment for new hires and wants their Claude Code sessions to begin on Sonnet, while leaving each person free to save another preference later. She had been asking everyone to switch by hand on their first day.

The `ANTHROPIC_DEFAULT_MODEL` environment variable suits this. It accepts a model alias or a model name and chooses what new sessions start on by default. It requires Claude Code v2.1.236 or later.

```text
ANTHROPIC_DEFAULT_MODEL=sonnet
```

The variable is a fallback. Claude Code starts a new session on its model only when none of the following selects one:

* the `--model` flag
* the `ANTHROPIC_MODEL` variable
* a `model` value in any settings file, including a choice saved with `/model`
* an organization default model

A new hire with none of these begins on Sonnet, and one who later saves Opus with `/model` starts on Opus.